A lab head who trained at the bench has always passed data analysis to the one computational person in her group. She would like to do more of it herself, but she doubts that an analysis tool suits someone whose days involve pipettes and grant meetings.

Anthropic has evidence on this from its early-access program for Claude Science, its agentic research app. The product is built first for computational and dry-lab biologists, but the program found that wet-lab scientists and PIs (principal investigators) adopt it close behind them. Anthropic's explanation is that Claude Science extends their computational reach the same way Claude Code did for non-engineers. The work is done through natural language with Claude. This lab head belongs to both of the groups that the early-access program saw following closely.